**Q: New to this. When Claude behaves a certain way in a Slack channel, where could that setting have been defined?**

Claude Tag, the feature that puts Claude in Slack as a teammate, has settings at three levels:

1. Your organization's Slack defaults, in claude.ai
2. Each Slack workspace
3. Each Slack channel

Inheritance runs down that list. A workspace inherits from the Slack defaults, and a channel inherits from the workspace it belongs to. So the behavior you see in a channel may come from the channel itself, from its workspace, or from the organization's defaults.

To change or audit workspace and channel settings from code, use the Claude Tag API, which is in beta for Claude Enterprise organizations.